**Q: I spend most of my week in bank feeds, so before I add the Intuit Accountant Suite connector to Claude I'd love to know what bank feed tools it exposes. What are they called?**

They all begin with the prefix `bank_feed_`. The Intuit Accountant Suite connector's bank feed tools include these nine:

```
bank_feed_categorize
bank_feed_get_match_candidates
bank_feed_list_transactions
bank_feed_list_connections
bank_feed_review
bank_feed_sync
bank_feed_run_read
bank_feed_check_posting_status
bank_feed_delete_excluded
```

The connector's Claude marketplace listing says a firm can connect bank and card accounts and then categorize and match transactions as they arrive in QuickBooks client books. The same prefix also appears on further tools for rules, such as `bank_feed_create_rule`, and for transaction imports, such as `bank_feed_transaction_import_start`.